Researchers at a small biotech have asked Daniel, the Organization Owner of their Claude Team plan, to give them a way to check single-cell RNA-seq data quality in Claude.ai. He has downloaded the ZIP for the single-cell-rna-qc skill, which gives Claude that quality control ability, and is about to upload it.

One settings check comes first. In Claude.ai, an Organization Owner on a Team or Enterprise plan opens Organization settings, searches for "Skills" and clicks the first result. Two switches matter there: the one for skills and the one for code execution. Both have to be turned on, so Daniel confirms each rather than stopping at the first.

With those two switches on, he moves to the upload. He opens the organization's skills and plugins, selects the add button at the top and uploads the skill zip file.